A lawyer who wants to know how a judge or opposing counsel has dealt with similar matters can ask Claude, and can also have it build a procedural timeline or go through the filings in a US federal or state case. These tasks make up the docket analysis feature of the Clio plugin, whose available features and jurisdictions vary by plan.